Claude Desktop on 3P can locate a Workforce Identity provider's endpoints in two ways. With OIDC discovery, take the provider's HTTPS discovery URL, remove `/.well-known/openid-configuration`, and end it with a slash when the discovery document's own issuer value does; the result goes in `issuer`. Without an issuer, supply the HTTPS authorization endpoint and the HTTPS token endpoint as a pair, in `authorizationUrl` and `tokenUrl`. All three attributes sit inside the `inferenceVertexWorkforceOidc` object.